# Troubleshooting checklist: image requests in Claude's Messages API

**I'm not sure that my image format is supported.**
Compare it with the supported media types: `image/jpeg`, `image/png`, `image/gif`, and `image/webp`. In everyday terms, those are JPEG, PNG, GIF and WebP files.

**I don't know which value belongs in the `type` field of `source`.**
An image block has a `source` object, and its `type` is one of `base64`, `url`, or `file`. These are the three ways that the Messages API lets you supply a picture to Claude.

**My image is already uploaded through the Files API.**
Use the `file` source type. Its purpose is to point at an image that was uploaded with the Files API.

**My application makes two calls for every picture.**
Check whether it sends a `base64` request and then a `url` request for the same image. The two are alternatives, and one is enough. Remove whichever call you don't want.

**I can't find the description in the response.**
A request with an image returns a standard message, so look in `content` for the block whose `type` is `text`. Find it by type and not by position. In Python, where `message` is the result of `anthropic.Anthropic().messages.create`:

```python
description = next(
    (block.text for block in message.content if block.type == "text"), None
)
```

**I want a reference point for token use.**
Anthropic's sample response for one JPEG and the question "What is in the above image?" on `claude-opus-5-6` lists `input_tokens` of 1030 and `output_tokens` of 350, ending with `stop_reason` `end_turn`. Those numbers describe that single example.